**Why Claude API output token counts exceed the visible reply**

*New to this. My Claude API call with thinking returned a short reply, yet the usage shows far more output than I can see. Is that a bug, and can I get a breakdown?*

It's expected. `usage.output_tokens` is the billed figure for the response, and it covers Claude's full thinking, the reasoning behind the reply, so it won't line up with the text on your screen. The breakdown is in `usage.output_tokens_details.thinking_tokens`:

```json
{
  "usage": {
    "input_tokens": 64,
    "output_tokens": 505,
    "output_tokens_details": {
      "thinking_tokens": 163
    }
  }
}
```

Here you pay for 505 output tokens, and 163 of them were spent on thinking. Don't add the two numbers together, since `thinking_tokens` is a portion already inside `output_tokens`.